A small team runs a recipe app that asks Claude to write a weekly meal plan. Some weeks the plan arrives as a table, other weeks as paragraphs, and the app's layout breaks. The developer wants to know which prompt changes make the results steadier.

Claude Platform offers four prompting techniques for making Claude's outputs more consistent:

1. **Specify the exact format** with JSON, XML or a custom template.
2. **Prefill the response**, meaning write the start of the `Assistant` turn yourself. This is not supported on Claude 4.6 and later models or on Claude Mythos Preview.
3. **Constrain with examples** of the output you want, which is more effective than abstract instructions.
4. **Ground answers in retrieval.**

For the meal plan, the developer can begin by writing out a template and adding one sample plan. If the app needs JSON that follows a schema, the structured outputs feature is the recommended choice instead.